If you write your own integration for a `self_hosted` environment in Claude Managed Agents (beta) and use neither the SDK helpers nor the CLI, returning `agent_toolset` results is your code's job. Those two tools would otherwise handle it automatically. Don't use `user.custom_tool_result` for this, since that event answers calls to your custom tools. The event for `agent_toolset` results in self-hosted sessions is `user.tool_result`.